An infinite-scroll list in a nonprofit's staff app shows the organization's Claude events, latest on top. The developer assumes that a parameter with "after" in its name fetches later events and is surprised when it returns earlier ones.

In the Compliance API, the cursor parameter picks the page direction, and the endpoint's sort order determines what that means in time. The Activity Feed is sorted newest first, so the next page is older. Scrolling down sends the response's `last_id` as `after_id`:

```bash
curl --fail-with-body -sS -G \
  "https://api.anthropic.com/v1/compliance/activities" \
  -H "x-api-key: $ANTHROPIC_COMPLIANCE_ACCESS_KEY" \
  -H "anthropic-version: 2026-10-21" \
  --data-urlencode "limit=2" \
  --data-urlencode "after_id=$LAST_ID"
```

Going back to the previous page sends `first_id` as `before_id`. Chats use the same parameters but sort oldest first, so this time direction does not carry over to them.